A museum's digital team is building a server so that an AI assistant can answer questions about the collection. Some answers need a caption, some a picture, some a recorded narration, and some a pointer to a catalogue file. Tomás, the lead developer, wonders whether he has to squeeze everything into plain strings.

He does not. Under the Model Context Protocol (MCP) specification 2026-07-28, the `content` field of a tool result holds items that each declare their kind in a `type` field. Five types exist:

- `"type": "text"` for text
- `"type": "image"` for images
- `"type": "audio"` for audio
- `"type": "resource_link"` for a link to a resource
- `"type": "resource"` for a resource embedded in the result

Tomás can return the caption as `text`, the picture as `image`, the narration as `audio`, and the catalogue file as either a `resource_link` or an embedded `resource`.